**Reading refusal fields after upgrading to Rust SDK 0.5.0**

Code that reads the fields of a refusal from a beta response needs a type check first once it runs on version 0.5.0 (2026-12-22) of the Anthropic SDK for Rust. The reason is that the beta field carrying those details was turned into a union of types, and its types gained `schema_enforcement_failed` in the same version. The field in question is `stop_details`.